Guessing at template names is slowing down a developer at a documentary film studio. She wants a ready-made starting point for a background-research agent and isn't sure which words the setup command will recognize.

The command is `/claude-api managed-agents-onboard`, which onboards a developer to Claude Managed Agents, Anthropic's hosted agent product. It accepts the name of a quickstart, meaning a template to onboard from. The accepted names are the file stems (file names without the extension) of the templates in the `shared/managed-agents-quickstarts/` directory of the `claude-api` skill. Listing that directory shows what can be typed. One such name is `deep-researcher`:

```
/claude-api managed-agents-onboard deep-researcher
```

She can also leave the name off. The bare command runs an interview, and after she describes the job, a template that fits is offered once.